**Q: Using thinking with tools. After the tool loop ends, the user types a normal follow-up. Does the cached history survive, and on which Claude models?**

A: It depends on whether the model preserves thinking blocks by default. When a request with thinking receives something other than a tool result, the prompt cache remains valid on:

- Claude Opus 4.5 and later Opus models
- Claude Sonnet 4.6 and later Sonnet models
- Claude Haiku 5.5
- All Claude Fable and Claude Mythos models

On any other model, such as Claude Haiku 4.5, every previously cached thinking block is stripped from context, and the messages after those blocks are removed from the cache. The tools and system caches stay valid in both cases.